**Q: Renewals keep sneaking up on me. Can Claude Cowork produce negotiation briefs on its own ahead of time?**

It can, with a scheduled task. Type `/schedule` in the prompt, or open Scheduled in the Claude Cowork sidebar. For vendor renewals, use:

```
/schedule Every Monday at 9am, check the contracts spreadsheet for any vendor renewing in the next 60 days, run /vendor-review against that vendor's folder, and write the brief to Procurement/<vendor>-renewal-<year>/.
```

Each week the task finds vendors renewing in the next 60 days, runs `/vendor-review` on each, and writes the redline and brief to the vendor folder, giving you a brief 60 days out. `/vendor-review` is the Operations plugin's vendor evaluation skill, which you can customize with your own standards first.